The iframe's own devtools console is the place to look when an MCP app widget misbehaves and the cause is unclear. Anthropic's `build-mcp-app` skill, in the `mcp-server-dev` plugin, says to open that console rather than the main app's, since violations of the widget's Content-Security-Policy (CSP), the restrictive policy its iframe runs under, are logged there.